**Q: I pulled a claude.ai chat into a Claude Desktop Code session, then deleted the chat. It's gone now, right?**

No. When you move a chat to Claude Code or add it with `@`, Claude Code saves a copy on your computer. Later sessions can read that copy, and it can include the chat's files and tool results. Deleting the chat leaves the copy, and a custom data retention period that your organization sets for chats doesn't apply to it.

To remove the copy, delete the session, and delete it on claude.ai/code too if it's listed there. Other copies may remain, and Anthropic also keeps a copy of the session.